**Admin keys** is the Claude Console page, found at https://platform.claude.com/keys/admin-keys, that handles deletion of an old Console Admin API key. A Console Admin API key is a stored secret that belongs to a Claude Console organization and can manage the whole organization. Delete the old one on this page once its replacement is in use and the program's calls succeed. It is a different page from **API keys**, where the Console lists the Developer API keys that call Claude.